Before a team reorganization, an engineering manager named Priya wants a complete inventory of her Anthropic organization's Workspaces, including retired ones and the one the organization has by default. A colleague wants only a handful for a quick test.

Both jobs use the `anthropic_workspaces` data source in the Anthropic Terraform provider. The Boolean `include_archived` decides whether archived Workspaces are in the response, and the Boolean `include_default` decides whether the organization's default Workspace is. The Number `max_items` sets the maximum number of items to fetch; when it is unset or 0, all items are fetched.

```hcl
data "anthropic_workspaces" "inventory" {
  include_archived = true
  include_default  = true
}

data "anthropic_workspaces" "sample" {
  max_items = 5
}
```

Priya leaves `max_items` out so nothing is cut off, and her colleague sets it to 5.